**Quadrant chart placement in fsi-strip-profile**

The fsi-strip-profile skill, from the investment-banking plugin in Anthropic's anthropics/financial-services repository, lays out a company profile's first page in four quadrants on a 4:3 slide measuring 10 by 7.5 inches. Its PptxGenJS examples for the horizontal bar chart and the pie chart both sit in the bottom-right quadrant, with coordinates given in inches. Labels are 10pt and the chart title is 12pt bold. The bar example sets them like this:

```javascript
x: 5.0, y: 4.1, w: 4.5, h: 3.0,
dataLabelFontSize: 10, catAxisLabelFontSize: 10, valAxisLabelFontSize: 10,
titleFontSize: 12, titleBold: true
```